# Design note: restricting MCP servers, hooks and plugins in Claude Code

**Scope.** MCP servers, hooks and plugins can each carry Claude Code session content off a machine. This note lists the managed controls that an administrator sets for each one and the OpenTelemetry events that an auditor collects.

**MCP servers.** Restrict them with `allowedMcpServers`, `allowManagedMcpServersOnly`, `deniedMcpServers` and the `managed-mcp.json` file. Collect `mcp_server_connection`, `tool_decision` and `tool_result`.

**Plugins.** Four managed settings apply: `strictKnownMarketplaces`, `disableSideloadFlags`, `syncClaudeAiPlugins` and `syncClaudeAiSkills`. Claude Code records plugin activity in `plugin_installed` and `plugin_loaded`.

**Hooks.** The two managed settings are `allowManagedHooksOnly` and `allowedHttpHookUrls`, and the events are `hook_registered`, `hook_execution_start` and `hook_execution_complete`.

**Decision on hooks.** The design does not rely on an empty managed `allowedHttpHookUrls` list to block HTTP hooks. Entries for that key merge across settings files, so a developer can add a URL to a list that the administrator left empty. The setting that decides which hooks run is `allowManagedHooksOnly`, and the design uses it for that purpose.

**Known visibility limit.** Turning on `OTEL_LOG_TOOL_DETAILS=1` is not enough to see where an HTTP hook sends its request, because that variable alone doesn't record the URL. The hook configuration appears only in `hook_definitions`, and `hook_definitions` also needs detailed beta tracing. Dashboards built without that tracing will show hook registration and execution events with no HTTP hook URL.